Midway through paging over a service account's workspaces, Mateo's sync job starts failing with a 400 status. He is a backend developer at a fintech company, and his homemade fix, retrying the same request a few times, changes nothing.

The job calls List Workspaces For Service Account, the beta Claude API endpoint `GET /v1/organizations/service_accounts/{service_account_id}/workspaces`. It pages with a cursor: the `next_page` value from one response is sent as `page` in the next request. When that cursor does not match an active membership, the endpoint returns a 400 invalid-request error. The way to recover is to restart pagination from the first page, so Mateo's error handler should drop the `page` parameter and begin the listing again. As with every call to this endpoint, the restarted requests need an `org:admin` OAuth access token, not an Admin API key.